Three things need to be in place before building a macOS desktop app on the Zoom Video SDK: an Xcode macOS app setup that includes the SDK frameworks, a backend service for tokens, and permissions for audio, video and screen along with entitlement checks. The list comes from the prerequisites in the macOS Video SDK skill (`skills/video-sdk/macos/macos.md`), one of the files of the partner-built Zoom plugin for Claude in the GitHub repository anthropics/knowledge-work-plugins.